**Q: My retrieval eval asks about well-known papers and repositories. I suspect a model could pass without ever searching. Is that a real concern?**

It is, and the audit guide of the eval-audit-and-sweep skill in Anthropic's anthropics/cwc-workshops repository has a check for it called "Answerable from memory". Tasks about real, named entities, such as a specific person, repository, paper or event, may be answerable from a model's parametric memory (what it already knows without looking anything up) even though the intent is to test a skill like retrieval or tool use. If the goal is to measure whether the model can do the work, the guide says the subjects need to be obscure enough, or synthetic enough, that recall alone does not carry the task.